**`host_constraint` in Claude Tag credential events**

`host_constraint` is the Activity Feed's name for a credential's `allowed_hosts`. It appears in the `updated_fields` of `ccr_agent_proxy_credential_updated` when those hosts change. The other two names, `display_name` and `auth`, match the credential fields they stand for. A change to `path_prefixes` alone produces only `ccr_agent_proxy_rule_updated`, with no credential event. `updated_fields` is empty if the organization uses a customer-managed encryption key or couldn't be checked for one. The Claude Tag API is in beta for Claude Enterprise organizations only.